For weeks, a screenplay feedback tool on the Messages API appended an empty `system` message after Claude's reply to change the effort level, and nothing broke. Then a teammate added a second `system` message directly behind it with the text "Focus on act two pacing." Requests started returning a 400 error.

Consecutive `system` messages in `messages` are judged together. An effort-only message has empty content and can follow any turn. Once any message in the run carries content (`text`, `tool_addition` or `tool_removal` blocks), the placement rules apply to the group as a whole. The group must then directly follow a `user` turn or an `assistant` turn ending in a server tool result, and it must precede an `assistant` turn or end the array.

On a model that supports mid-conversation system messages, appending both after the writer's next `user` turn satisfies those rules.